An `input_transformations` entry's `path` is the starting point for identifying a thinking block that the Claude API dropped in `drop_block` mode. Preserved thinking, on models such as Claude Fable 5.1, drops replayed reasoning whose earlier conversation was edited. Resolve the `path` against the request body that was actually sent to reach the block. Then key the block by its own content: `signature` for a `thinking` block, and `data` for a `redacted_thinking` block. Those values stay the same across requests, while the path can change when history is truncated or compacted.